Whether an application streams Claude's output or waits for the complete message, it can have the Claude API retry a safety classifier refusal on a different model. A refusal can arrive partway through a stream, which matters for structured outputs: unfinished JSON can precede the `fallback` block, so the application should read the last `text` block. The feature that covers both delivery modes is server-side fallback, a beta that applies only to requests carrying the `fallbacks` field.